`dotnet add package Anthropic` is the command that adds Anthropic's C# SDK for the Claude API to a .NET project as a package reference. It is the second of four steps in the standard setup:

```bash
dotnet new console
dotnet add package Anthropic
# edit Program.cs
dotnet run
```

Between them, these steps supply the `.csproj` project file and the reference to the SDK. The developer's own work goes into `Program.cs`, which holds the code that calls Claude, and `dotnet run` then builds and executes it.